**When our backend is overloaded, is it better for our Claude for Legal connector to hang until it can answer, or to fail?**

Fail cleanly. The connector guide in Anthropic's anthropics/claude-for-legal repository, CONNECTORS.md, asks for rate limits and errors that degrade gracefully, and it says outright that "a clean error is better than a timeout." The Claude for Legal plugins have a fallback for when a connector isn't responding. So when your MCP server, the connector the plugins call for your data, hits a rate limit or cannot serve a request, the guide's preference is that it return a clean error rather than leave the call to time out.